Suppose a Claude app takes a screenshot as input and produces a file, and its `/claude-api build-eval` report should display both inline. Each artifact gets saved as its own sidecar file and then referenced from the eval data. The screenshot is an input, so its reference belongs on that case's row in `results.jsonl`. The generated file is an output, so its reference belongs on the trace turn in the case's transcript. The field used in both locations is `attachments`.